**Q: One of our members already has a monthly limit that wasn't made in Terraform. If I declare the same one with `anthropic_beta_spend_limit`, my understanding is that Terraform adopts it instead of making a duplicate. Correct?**

Correct. An Anthropic organization has only one spend limit for each combination of scope and period. When a limit already exists for the `scope` and `period` you declare, applying the `anthropic_beta_spend_limit` resource takes that existing limit over and sets its `amount` to the value in your configuration. The takeover has a consequence at teardown: destroying the resource deletes the limit, including one that existed before Terraform managed it.